Before any code is assessed, the pull request has to be checked out and its details and changes collected. One command handles the checkout and two more gather the context, in this order:

```
gh pr checkout $ARGUMENTS
gh pr view $ARGUMENTS
gh pr diff $ARGUMENTS
```

Each takes `$ARGUMENTS`, the PR number or URL that the user supplied. These are the instructions Claude receives in the first two steps of `.claude/commands/review-pr.md`, the `review-pr` command in the anthropics/claude-cookbooks GitHub repository.